**Writing individual accounts into a Google Cloud policy for EFS**

A Google Cloud policy edit may need as long as 15 minutes to take effect, so leave that time after allowing accounts for an Enterprise Frontier Safeguards (EFS) bucket, a beta capability of Claude Platform. When you make the edit, put `serviceAccount:` in front of each address:

```text
serviceAccount:anthropic-efs-read@anthropic-storage-us.iam.gserviceaccount.com
```

Update every domain-restricted sharing constraint that applies to the bucket's project. The one that accepts accounts individually is `constraints/iam.managed.allowedPolicyMembers`, and all of the required accounts, both Anthropic's and your project's Cloud Storage service agent, go into it.